Halfway through a nightly cleanup, a logistics company's script lost its network connection. Tomás, the operations engineer, doesn't know which of forty containers of agent memories on Amazon Bedrock were retired before the drop, and he is preparing to write a ledger file to avoid calling any of them twice.

He can skip the ledger. With Claude Managed Agents on Amazon Bedrock, the beta endpoint `POST /anthropic/v1/memory_stores/{memory_store_id}/archive` returns a memory store unchanged when that store is already archived. A memory store here is a named container for agent memories. Tomás can rerun the whole list: stores archived in the first pass come back as they are, and the remaining ones get archived.

The list itself still deserves a careful review, since archiving can't be undone for any store that the script reaches for the first time.